`word/document.xml` holds the main contents of an unpacked Word file, and the docx skill tells Claude always to grep it immediately before writing the script for each batch of tracked changes. The search verifies the text content, shows how the text is split across `<w:r>` run elements and gives current line numbers. The skill, an example in Anthropic's article on creating Skills, explains that the timing matters because line numbers change after each script run.